Approval from just 1 person, either a Core Maintainer or a Lead Maintainer, is what it takes to become a Community Moderator in the Model Context Protocol (MCP) project. Joining the Core Maintainers is decided at a higher level, since the Lead Maintainers approve that advancement. Both rules appear in the advancement approval table of SEP-2148, the Specification Enhancement Proposal titled MCP Contributor Ladder and created 2026-01-15.